Three processor architectures, x64, x86 and ARM64, are the targets a developer can look to when building a Windows video application with Zoom's SDK. The partner-built Zoom plugin for Claude groups them under multi-platform support in its `video-sdk/windows` skill, where they are listed among the features of the Zoom Video SDK for Windows.